**Repeated-block thresholds are fixed**

The repeated-block thresholds in Claude Code auto mode are the points at which auto mode pauses and Claude Code resumes prompting you: 3 classifier blocks in a row, or 20 blocks in total. The classifier is the model that reviews actions in auto mode in place of the user. You can't change either threshold. When Claude Code asks for your approval at 20 total blocks, it resets that count.